**Our Claude Approvals check went red with "A classifier had no result." On another rule, the same kind of failure didn't block anything. Why the inconsistency?**

What matters is where the rule reads the classifier. When a run gives no answer, its condition normally reads `error` or `incomplete`, and either value is handled the same way in these two places:

- **In an override**, a conditional change to the rule's verdict: an override that needs the answer leaves the rule's own `verdict` in place.
- **In the rule's own `if`**: if that condition needs the answer, the **Claude Approvals** check fails with the title **A classifier had no result**.

Your red check points to a rule whose own `if` needed the missing answer. Claude Approvals is in public beta for Team and Enterprise organizations.